Admin API keys, which have the form `sk-ant-admin01-...`, cannot call the Compliance API's chat, file, project, or attachment endpoints. A request to any of those endpoints that authenticates with an Admin API key returns 403 Forbidden. These Claude Enterprise endpoints instead take a Compliance Access Key (`sk-ant-api01-...`), created in claude.ai, that carries the `read:compliance_user_data` scope.